The first hop of a Claude Enterprise MCP tunnel's data path runs between a member's app and Anthropic, through Anthropic's content delivery network (CDN). The tunnel's TLS session doesn't cover it, since that session protects only Anthropic to your proxy. On the first hop the CDN can read tool arguments and results. The CDN can also read a credential that you send to Anthropic, for example a token for your MCP server or an OAuth client secret.